**When a project-enabled plugin loads with no command at all**

Some plugins that a project turns on in `.claude/settings.json` load in Claude Code without `claude plugin install` or any other step from you, even though an install is normally required. Two situations produce this. In the first, the plugin's marketplace entry uses a relative path and you added that marketplace from a local path, so Claude Code picks the plugin up when the session starts. In the second, the plugin is in a seed directory.